**Cloud providers supported by the Claude Code GitHub Action**

The Claude Code GitHub Action (`anthropics/claude-code-action`) can run inference through three cloud providers as alternatives to the Claude API: Amazon Bedrock, Google Cloud's Agent Platform, and Microsoft Foundry. The one to pick is the provider where your organization already has access to Claude models. The setup steps differ among the three only in the cloud-side configuration, which covers how the cloud account is set to trust the workflow's OpenID Connect (OIDC) token.